A $25.00 budget on a Claude Managed Agents session is written as `"2500"`, because the value is expressed in cents and passed as a string. By the same rule `"500"` is $5, and a developer who types `"25"` has set 25 cents. C# code supplies the figure when creating the session:

```csharp
Budget = new() { MaxListCost = new() { Amount = "2500", Currency = "USD" } },
```

This line goes in the argument to the beta method `client.Beta.Sessions.Create`, where the full path to the value is `Budget`, then `MaxListCost`, then `Amount`.